A custom skill such as `/offer-package`, saved from an offer task in Claude Cowork, carries your offer template, your email tone, and your branded deck layout. Sharing it with teammates lets every recruiter and hiring manager produce the same quality of offer artifact. Candidates get a consistent experience no matter which team is closing them.